**Worked example: two Amazon Bedrock questions, two opposite verdicts**

The Claude Cookbook guide "Retrieval augmented generation" (RAG), published July 2, 2024, grades its pipeline end to end. In the recorded run, Claude 3 Haiku wrote a Generated Answer and Claude 3.5 Sonnet acted as judge, comparing it with a reference called the Correct Answer. Each verdict had this shape:

```xml
<content>
<explanation>The Generated Answer is incorrect. ...</explanation>
<is_correct>false</is_correct>
</content>
```

*Question one: what are the initial setup steps for using Claude through Amazon Bedrock?* The reference listed two: install and configure the AWS CLI, and install an SDK. The Generated Answer began with authentication and creating a client, which come after those steps. Claude 3.5 Sonnet returned `false`, because the AWS CLI step was critical information and it was missing.

*Question two: how do you see which Claude models an AWS region offers?* Both answers gave the same command:

```bash
aws bedrock list-foundation-models --region=<region> --by-provider anthropic --query "modelSummaries[*].modelId"
```

Both also said to swap `<region>` for the desired region, with `us-west-2` as the example. The phrasing around the command differed slightly, and Claude 3.5 Sonnet returned `true`.

The pair shows the judge's rule in that run. Matching substance earned `true`, even with other wording or with extra detail that contradicted nothing. An omitted critical point, or a substantively different step, earned `false`.